# Support ticket: "My Claude cURL request only works in one terminal tab"

**Reported by:** Tomás, who is trying the Claude Messages API for the first time.

**What he did.** Tomás covered the prerequisites correctly. He signed up for a Claude Console account at https://platform.claude.com/, created an API key as his credential, and picked cURL as the way to send the request (the `ant` CLI or a short program using an Anthropic SDK would also have worked). In his first tab he ran:

```bash
export ANTHROPIC_API_KEY="sk-ant-..."

curl https://api.anthropic.com/v1/messages \
  -H "content-type: application/json" \
  -H "x-api-key: $ANTHROPIC_API_KEY" \
  -H "anthropic-version: 2026-10-21" \
  -d '{
    "model": "claude-opus-5-6",
    "max_tokens": 1000,
    "messages": [{"role": "user", "content": "Suggest a name for a hiking club."}]
  }'
```

He then pasted only the `curl` command into a second tab and got no answer from Claude.

**Cause.** An `export` sets the variable for the current shell session and nothing more. The second tab was a new session, so `$ANTHROPIC_API_KEY` had no key to put into the `x-api-key` header.

**Resolution.** Tomás repeated the `export` line in the new tab. We pointed out that the variable is also the one the Anthropic SDK and the `ant` CLI read automatically, so the same session limit matters when he moves beyond cURL.

**How he confirmed the fix.** A Messages API reply came back. Besides `content`, such a reply includes `model`, an `id` in the style of `msg_013mHbppMPd2PrVJzGMZPt2D`, `stop_reason`, `stop_sequence`, `stop_details` and `usage`. In Anthropic's quickstart example, `stop_reason` is `"end_turn"`, both `stop_sequence` and `stop_details` are `null`, and `usage` is `{"input_tokens": 21, "output_tokens": 305}`.